**Is tracing stable after a move from the Claude API to a cloud platform?**

A team planning to move from the Claude API to Microsoft Foundry asks whether span support keeps its stable status there. It does: both are marked stable. So are Claude Models on Google Cloud in the Google managed and the Anthropic managed forms, Amazon Bedrock, Amazon Bedrock (bedrock-runtime) and Claude Platform on AWS. That makes seven platforms for the feature in question, OpenTelemetry tracing in the Anthropic SDK, whose overall status is stable too.